Devices must already have the new 3,650-day retention periods before an admin makes the final configuration change for keeping idle sessions in Claude Desktop on third-party clouds. Those periods are `chatSessionRetentionDays`, `coworkSessionRetentionDays`, and `codeSessionRetentionDays`, and Anthropic's November 3, 2026 notice lists updating them first. Only after that condition is met does the admin remove the deprecated Suspend session deletion key, `sessionRetentionHold`, whose support ends on December 17, 2026.